Lotte Homeshopping chose Claude deployed through the messaging platform Sendbird for three strengths that Anthropic's case study names. The first was accuracy and judgment, which quality assurance (QA) work demands when documentation and product specifications are reviewed. The second was access management: the solution handled partner access controls while ensuring complete data validation for each product, a critical requirement of the Korean retailer's security framework. The third was scalability, meaning clear pathways to expand AI services across departments.